`BetaManagedAgentsAutoPolicy` represents the `auto` permission policy of Claude Managed Agents in the PHP SDK, a policy under which a tool call can pause for approval. Passing `BetaManagedAgentsAutoPolicy::with()` as `permissionPolicy` inside `BetaManagedAgentsAgentToolsetDefaultConfigParams::with()` makes it the default of the agent toolset. The argument-free call works on PHP SDK 1.0.0 and later.

```php
use Anthropic\Beta\Agents\BetaManagedAgentsAgentToolsetDefaultConfigParams;
use Anthropic\Beta\Agents\BetaManagedAgentsAutoPolicy;

$defaultConfig = BetaManagedAgentsAgentToolsetDefaultConfigParams::with(
    permissionPolicy: BetaManagedAgentsAutoPolicy::with(),
);
```

The resulting object is supplied as the toolset's `defaultConfig` argument.